**`source.client` values in Inference hooks**

`source.client` names the kind of app behind a frame that Inference hooks (Claude Enterprise only) send to an AI security server.

| Value | Meaning |
| --- | --- |
| `"mobile"` | Phone or tablet app |
| `"desktop"` | Desktop app |
| `"web"` | Browser page, including a phone's |
| `"cli"` | Command-line tool |
| `"ide"` | Code editor extension |
| `null` or absent | Unknown, or none of these |

In prompt frames and tool call frames, it normally describes the app that sent the user's latest message. In a file frame, it describes the app that uploaded the file.